Before a board meeting, a product manager at an online coaching startup asks for total video use since January, split by month. For apps on the Zoom Video SDK, the partner-built Zoom plugin (anthropics/knowledge-work-plugins) provides `getYTDUsage()` in its "Minutes Calculation for Billing" guide. YTD means year to date. The function calls `calculateMonthlyUsage(year, month)` for January through the current month and fetches them in parallel:

```javascript
const monthPromises = [];
for (let month = 1; month <= currentMonth; month++) {
  monthPromises.push(calculateMonthlyUsage(year, month));
}
const monthlyResults = await Promise.all(monthPromises);
```

It then sums `totalSessions` and `totalParticipantMinutes`, where participant-minutes add up each participant's time in a session. The result contains `year`, `asOfDate`, `ytdTotals` (sessions, rounded minutes and an `estimatedCost`), `monthlyBreakdown`, `growthRates` and `averageMonthlyUsage`, the total divided by the current month number. The cost comes from `estimateMonthlyCost`, whose rates are example values.